**Q: Plan mode in Claude Code: does reading a coworker's artifact trigger a prompt? And what if Claude uses WebFetch for it?**

Yes to the first. In plan mode, Claude Code asks before the Artifact tool reads an artifact that someone else in your organization made. An artifact here is a live page published to claude.ai from Claude Code, and you'd have Claude read it by giving the URL or attaching it from `/artifacts`. The prompt is in addition to whatever your permission mode or rules require.

As for WebFetch, when Claude reads the artifact with that tool, WebFetch's own prompting rules still apply.